`always_ask` and `auto` are two values of the `bash` tool's permission policy in Claude Managed Agents (beta). Choosing either one lowers the risk that a prompt injection, meaning instructions hidden in untrusted input that the agent reads, copies files out of the sandbox through an allowed host. The setting matters because an allowed host generally accepts uploads as well as downloads, and the agent toolset's default policy, `always_allow`, runs `bash` commands without approval.